**Session update returns 400 when I drop an MCP server. Self-hosted Claude Managed Agents 0.20.0. Did the removal at least go through?**

No. The update was rejected, and the agent still has its access to that MCP server.

Removing an MCP server from a session takes two changes in 0.20.0: you remove the MCP server itself, and you remove its toolset. Both have to be in the same update. An update that makes only one of the changes gets the `400` error.

If your code dates from 0.18.0, this is one of the requests that worked there and fails in 0.20.0. Resend the update with both removals, and have your code treat a `400` here as a sign that access wasn't revoked.